**Model requests keep using the proxy after `NO_PROXY` was updated**

On a developer machine that defines lowercase `no_proxy` alongside the uppercase form, leaving the gateway's host out of the lowercase list keeps model requests flowing through the proxy. Listing it in both avoids that. The exclusion matters in the first place because Claude Code sign-in to a Claude apps gateway covered by `HTTPS_PROXY` or `HTTP_PROXY` requires either that `NO_PROXY` entry or a proxy with a hostname resolving to private addresses.